Near the end of the month, a head of customer success counts the clients still waiting for their performance recap and sees that her team cannot reach them all. She asks how high the volume can go once preparation stops being the bottleneck.

One data point comes from Impel, the automotive AI company profiled in an Anthropic customer story. Impel's account team delivered close to 1,000 monthly business reviews in a single week, a company record.

Claude-drafted briefs helped the team get there. Claude writes each brief straight from Snowflake and surfaces the moments worth spotlighting, so a review takes about 30 minutes to build, where reps once spent 3 to 4 hours assembling it by hand. The figure of close to 1,000 describes Impel's record week, and the story credits the briefs with helping to reach it.